**`status` and the wait tool inside a batch**

The `status` field of a `tool_result` block and the wait tool are the two request elements of async tools on the Claude Messages API. `status: "running"` marks a call whose result comes later, and the wait tool lets Claude pause until it does. Neither works in batch processing, where async tools aren't available. A batched request that contains either one ends with an `errored` result.